**Q: I allowed writes to `/tmp/claude` in my sandbox runtime settings on WSL2. It worked yesterday, but after a reboot the grant seems to be ignored. What happened?**

The directory probably disappeared. On Linux and WSL2, the sandbox runtime (`@anthropic-ai/sandbox-runtime`, a beta research preview) honors a write grant only when the path already exists, and a restart can wipe `/tmp`. Create `~/.claude`, `~/.claude.json`, and the runtime files directory before you start Claude Code the first time, and repeat it after every restart:

```bash
mkdir -p ~/.claude "${CLAUDE_CODE_TMPDIR:-/tmp/claude}" && { [ -f ~/.claude.json ] || echo '{}' > ~/.claude.json; }
```

The command uses `CLAUDE_CODE_TMPDIR` if you set it, and writes `{}` to `~/.claude.json` only when that file is missing.